**Code review: a Python report on Cowork tool failures**

The script reads `tool_result` events from Cowork's OpenTelemetry export (Team and Enterprise plans; Claude desktop app 1.1.4173 or later for sessions on a user's computer). Cowork logs this event when a tool completes execution. Each `event` below is a dictionary of one event's attributes.

```python
for event in tool_results:
    if not event["success"]:
        print(event["tool_name"], event["tool_input"])
```

**Comment 1.** `success` is the string `"true"` or `"false"`. Both are truthy in Python, so this branch never runs.

**Comment 2.** `tool_name` hides which connector failed. A tool from an MCP server is recorded as the literal `mcp_tool`, unless it replaces a built-in tool such as `Bash` and takes that name. `mcp_server_name` and `mcp_tool_name` are inside `tool_parameters`, a JSON string that can be absent when content capture doesn't include `toolDetails`.

**Comment 3.** Don't treat `tool_input` as a complete record. It holds JSON-serialized arguments for all tools, MCP tools included, but strings over 512 characters are truncated and the whole value is limited to about 4K characters. Content capture settings determine whether tool inputs are included.

**Comment 4.** Print `tool_use_id`. The tool decision event with the same value shows how the call was approved.

```python
import json

for event in tool_results:
    if event["success"] == "false":
        params = json.loads(event.get("tool_parameters") or "{}")
        print(event["tool_use_id"], event["tool_name"],
              params.get("mcp_server_name"), params.get("mcp_tool_name"),
              event.get("error"), event["duration_ms"])
```

Besides the standard attributes, the event also offers `event.timestamp`, `event.sequence`, `tool_result_size_bytes` and, for MCP tools, `mcp_server_scope`.